When a call fails, a wedding-planning assistant on Claude Fable 5.2 retries the same chat on Claude Fable 5.1. The retries succeed, yet that first fallback turn is slower and pricier than usual.

The cause lies in `thinking` blocks, which carry the model's earlier reasoning. Claude Fable 5.1 can't read blocks from Claude Fable 5.2, so the API drops them, completes the request, and doesn't bill the dropped input tokens. Claude Fable 5.1 then works without that reasoning, which can raise cost and latency on the first turn after the switch. The developer should expect this on any router or fallback path.

The Mythos versions follow the same one-way rule. A conversation moved from `claude-mythos-5-1` to `claude-mythos-5-2` keeps its reasoning, because Claude Mythos 5.2 reads the older blocks. Moving back, Claude Mythos 5.1 can't read the newer blocks: they are dropped and the request succeeds.